**`Ctrl+L`, `Cmd+K` and `/clear` in Claude Code fullscreen rendering**

`Ctrl+L` redraws the screen in Claude Code's fullscreen rendering (a research preview) when the display looks garbled or partially blank. The conversation and your input stay in place. `/clear` is different: it starts a new conversation. `Cmd+K` acts like `Ctrl+L` when your terminal passes it through to Claude Code. iTerm2 handles `Cmd+K` itself and clears its own screen, after which Claude Code detects the cleared screen and repaints the conversation. Some versions before v2.1.280 treated `Ctrl+L` differently.